Every location on a neuroscientist's tissue plot has come out the same color. He labeled each spot with its most abundant cell type, and one type won everywhere. The labels came from DestVI proportions, the per-spot cell type estimates that scvi-tools makes from a single-cell reference, stored in the columns listed in `prop_cols`:

```python
adata_spatial.obs['dominant_type'] = adata_spatial.obs[prop_cols].idxmax(axis=1)
```

According to the spatial deconvolution guide in the scvi-tools skill, part of Anthropic's bio-research plugin, all spots having the same type is caused by over-smoothing. The guide's remedy has two parts: adjust the model parameters, and check the diversity of the single-cell reference. It does not say which parameters to change for this problem. For the diversity check, he can see how many cell types the reference holds and how many cells each has:

```python
print(f"Cell types: {adata_sc.obs['cell_type'].nunique()}")
print(adata_sc.obs['cell_type'].value_counts())
```